Victor administers the host that runs his company's Claude apps gateway. He wants to decide which TLS key exchanges the gateway proposes on its outbound connections, and in which order.

On a gateway host with Claude Code v2.1.348 or later, `CLAUDE_GATEWAY_KEY_EXCHANGES` does this. It takes a colon-separated list of the key exchanges the gateway offers when it connects out, with the preferred one first:

```bash
export CLAUDE_GATEWAY_KEY_EXCHANGES="X25519MLKEM768:P-384:P-256:X25519"
```

Victor checks three things before rolling it out. A server that accepts none of the listed exchanges refuses the connection, so a short list can cut off a destination. An unknown name, such as a typo, stops the gateway from starting. And Postgres connections use the list only with `sslmode=verify-ca` or `sslmode=verify-full`; under any other mode the list does not apply to them.